**Anatomy of `conversation-0001.jsonl`**

`captures/conversation-0001.jsonl` is an example of a preserved-thinking capture file. It covers exactly one conversation. Every line is one Claude API request body, the lines follow send order, and no request is skipped. Assistant turns keep their `thinking` blocks and `signature` values exactly as the API returned them. Files of this shape are the input for finding history edits on preserved-thinking models such as Claude Fable 5.1:

```text
python3 shared/preserved-thinking-migration/prefix_diff.py captures/conversation-0001.jsonl
```